**Q: Which Opus names can I put in a Claude Messages API request, and how do they differ on paper?**

The `model` body parameter names the model that will complete your prompt. Anthropic describes `claude-opus-5-6` and `claude-opus-5-5` as powerful intelligence for coding, knowledge work and long-running agents. The values `claude-opus-5`, `claude-opus-4-8`, `claude-opus-4-7` and `claude-opus-4-6` carry a shorter description: powerful intelligence for long-running agents and coding.

```json
{
  "model": "claude-opus-5-6",
  "max_tokens": 1024,
  "messages": [{"role": "user", "content": "Hello, Claude"}]
}
```

Avoid `claude-opus-4-5` for new work. It is deprecated and reaches end-of-life on January 22, 2027, with `claude-opus-5-5` as the migration target.